**The `models` list on a Claude apps gateway upstream**

`models` is an optional list that every upstream of the Claude apps gateway can carry, where an upstream is a provider that the gateway sends requests to. It was added in Claude Code 2.1.295 on October 8, 2026. When the list is present, only the models named in it are sent to that upstream, and the restriction holds on failover too. One `*` in an entry is treated as a wildcard.